**Which Windows package to deploy, and why**

On Windows, admins rolling out Claude Desktop on 3P, which is Claude Desktop connected to a third-party inference provider, should deploy the `.msix` package and plan for the administrator rights its installation needs. They also need the Virtual Machine Platform feature on those machines and hardware virtualization on every device. These requirements come from Claude Cowork. To learn whether a fleet meets them, admins test one hardware model after another with the Cowork readiness check.